**What a streamed Messages API response carries**

Streaming is the Claude API feature that lets the model begin sending its response before the full output is complete. When a Messages API response is streamed, it reaches the client incrementally, carried by server-sent events. The application can handle each piece as it arrives, refreshing the user interface or doing other work in parallel.

The increments are called deltas, and they come in more than one kind. A stream includes deltas for text, deltas for tool use, and deltas for extended thinking. A developer building an agent that calls tools can therefore stream its responses too, since streaming covers more than the prose that a user reads.

The metric most tied to streaming is time to first token (TTFT), the time from sending the prompt until the model generates the first token of its response. TTFT is especially relevant when a streaming application aims to feel responsive. Streaming can significantly improve perceived responsiveness, because users watch the output appear in real time.

Streaming is one of several ways to address latency, alongside choosing a faster model and trimming prompt and output tokens. To see how such techniques can be judged with measurements, a developer can run the Claude Cookbook notebook "latency optimization on the Claude API", found at https://platform.claude.com/cookbook/latency-optimization-latency-optimization. The notebook builds a latency eval for a sample agent, then applies one technique at a time, and checks that the agent's output quality stays above a threshold. It serves as a hands-on example for anyone who needs to build a latency eval for an agent.